Token counts, cost and web tool activity for a Managed Agents session on Amazon Bedrock are grouped together in the sample response. Tokens appear as `input_tokens`, `output_tokens`, `cache_read_input_tokens` and `cache_creation`, which splits into `ephemeral_1h_input_tokens` and `ephemeral_5m_input_tokens`. Cost appears as `list_cost`, pairing a string `amount` with a `currency` such as `USD`. `server_tool_use` counts `web_fetch_requests` and `web_search_requests`. With `active_seconds`, these form the `usage` object of the Claude API's beta Get Session (Amazon Bedrock) example; `duration_seconds` lives in a separate `stats` object, which has its own `active_seconds`.